Tomás ships a trip-itinerary MCP App in Claude. Each tool call mounts another widget iframe, and the copies elect the newest over a `BroadcastChannel` using a server key (`createdAt`, `seq`) from the `toolresult` event. When the key is slow, his widget times out and uses `Date.now()`. He currently discards a key that shows up afterward, so the instance keeps its stopgap value forever.

A late server key should not be discarded. The widget adopts it, recomputes `superseded` (the flag that disables an older copy) against the peers it has already heard from, and re-announces so siblings update their view of it. In TypeScript, the recompute step is:

```ts
superseded = [...peers.values()].some(isYounger);
```

Here `peers` is the Map of sibling keys, and `isYounger` reports whether a sibling is newer. The new result may flip the instance back to live, so his rendering has to handle that direction as well.